**Looking on the wrong website**

Twenty minutes of clicking through platform.claude.com hasn't turned up the file. A developer at a library-catalog chat service wants to add Claude Fable 5's safety write-up to the project wiki, and she keeps guessing at addresses next to the API pages.

The document is the system card, which covers safety evaluations and deployment decisions. It is hosted on anthropic.com, not on platform.claude.com: https://www.anthropic.com/claude-fable-5-mythos-5-system-card.

Two model names appear in that address because the card is a joint document for Claude Fable 5 and Claude Mythos 5. She has the right link even though her service only calls `claude-fable-5`. Claude Mythos 5 shares Claude Fable 5's specifications and pricing, but it is offered separately for defensive cybersecurity workflows, and only to organizations verified through Anthropic's verification programs.